**How do I nudge Claude for just the current turn without the note hanging around in its view?**

Use a turn-scoped system message, a beta feature on the Claude API for models that accept mid-conversation system messages. Set `clear_at` to `"next_user_message"` and send the beta header `mid-conversation-system-clear-at-2026-08-21`:

```json
{
  "role": "system",
  "clear_at": "next_user_message",
  "content": "Run the linter before you report that a task is done."
}
```

In a tool loop, place it after the user message that carries the `tool_result` blocks. The API clears it at the next user message, and Claude stops reading it from then on. On Claude Sonnet 5.5, avoid sending one after every tool result, because that model can ignore it as a prompt injection.